**The Agent Skills API quickstart: entry requirements**

The Agent Skills quickstart is a tutorial on creating a PowerPoint presentation with the Claude API, covering how to enable Skills, make a request and access the generated file. It works with a Claude client SDK for your language, or with `curl` together with `jq`. It also assumes basic familiarity with making API requests. A Claude Console account is required: sign up at platform.claude.com, or sign in to an existing account.